Following an old team wiki page, Henrik commented `@claude review` on his pull request and expected Claude to return after each commit. He got one review, pushed twice more, and heard nothing.

The wiki describes earlier behavior of Code Review, the managed service that has Claude review GitHub pull requests. Before a July 2026 update, `@claude review` subscribed the pull request to push-triggered reviews. The plain command now starts a single review with no subscription.

Anyone who relied on the old behavior should comment this instead:

```text
@claude review always
```

That command starts a review and subscribes the pull request, so later pushes start reviews. Henrik posts it as a new top-level comment with the whole command on one line, and updates the wiki to use the `always` form.